**Q: Our codebase is ancient and we answer to regulators. Has anyone in finance who adopted Claude said how a team like ours should begin?**

Yoni Assia, founder and CEO of etoro, addressed this in Anthropic's case study on his company, a trading and investing platform whose products have to hold up to regulators in multiple markets. His advice to engineers who think their codebase is too old or too regulated is to start small. "Start with one real bottleneck," he said. "Give Claude the relevant context, ask it to map the system, propose changes and write tests, then let engineers review, approve and own the result." In that division of work, Claude maps, proposes, and writes tests, while approval and ownership stay with the engineers.